Claude on Android can draft messages for the device's default messaging app or for third-party apps such as WhatsApp, Slack and Messenger. It can also compose emails that open directly in the device's email app with the content pre-filled. One limitation applies to both uses: Claude does not have direct access to the user's contacts. Messaging and email support is available on all Claude plans.